**Finding the token that Claude Code saved at sign-in**

Where a claude.ai OAuth token ends up after `claude auth login` depends on the operating system and, on a Mac, on whether the Keychain is writable. A macOS machine with a writable Keychain holds it in the OS keychain. When someone signs in to a Mac over SSH, the login Keychain typically stays locked and can't be written, so Claude Code uses a file. Linux and Windows machines use that same file, and its path is `~/.claude/.credentials.json`.